**Which server does the connector in Meta Ads Skills by PaidSync.ai talk to?**

It connects to mcp.paidsync.ai. The connector is named Paidsync and is included in the Meta Ads Skills by PaidSync.ai plugin on the Claude marketplace, alongside the plugin's skills for Facebook and Instagram ads. This connector is what lets the skills work live. The other way to use the plugin is with exports from Ads Manager, so the connection to mcp.paidsync.ai is the live route of the two that PaidSync.ai's listing describes.